Tomás got paged at night for a queue problem. The next morning he found that the graph had been sliding the wrong way for days without triggering anything, and nobody had mentioned it when he took over.

Loose ends of that kind are what the `handoff` skill in Anthropic's On-Call Kit asks Claude to look for when it writes the weekly note for the incoming on-call. After gathering pages, alert channels, code changes, metrics, `lessons.md` entries and incident records, Claude is told to cross-reference them and find orphans, meaning items that lack their expected counterpart. The skill gives three examples: an alert with no thread, a lessons entry with no incident, and a metric trending wrong with no alert.

According to the skill, these orphans are usually the "watch this week" items, the things most likely to page the person taking over.